# Pull request description: move the receipt extractor from Claude Opus 4.6 to Claude Opus 5.6

**What the service does.** It sends photographed receipts to the Messages API and returns line items.

**Request after this change:**

```json
{
  "model": "claude-opus-5-6",
  "max_tokens": 5600,
  "output_config": { "effort": "high" },
  "messages": [{ "role": "user", "content": "..." }]
}
```

**Why `effort` is now explicit.** Our old requests omitted it and got the Claude Opus 4.6 default, `high`. Claude Opus 5.6 defaults to `medium`, one level lower. Pinning `output_config.effort` to `high` keeps the level we tested. A follow-up will compare several levels.

**Why `max_tokens` went from 4,096 to 5,600.** Compared with Claude Opus 4.6, the Claude Opus 5.6 tokenizer can turn the same text into up to about 35 percent more tokens. I added the same headroom to the cost forecast and checked our client-side estimator against token counting.

**Why photos are downsampled before upload.** High-resolution image support is automatic on Claude Opus 5.6, and a full-resolution image can use about three times as many tokens as on Claude Opus 4.6. Printed receipts don't need the extra detail. Faded ones keep full resolution.

**No change needed for caching.** The minimum cacheable prompt, meaning the shortest prompt that prompt caching accepts, drops to 512 tokens on Claude Opus 5.6. Shorter prompts can be cached with no code edit.

**Blocker for the reviewer.** Our organization holds a Priority Tier commitment, and Claude Opus 5.6 doesn't support Priority Tier. Capacity for this service has to be planned separately before we merge.